A user who wants to mark up a PDF together with Claude, and check the work as it goes, can give Claude a file path or a URL and proceed section by section. Claude's instructions are to suggest markup and apply it, then wait while the user looks over that batch in a live viewer. The command that provides this is `/pdf-viewer:annotate`, whose argument hint is `[path-or-url]`. It belongs to the PDF Viewer plugin in the anthropics/knowledge-work-plugins repository on GitHub.